**`oidc.use_proxy` (Claude apps gateway)**

`use_proxy` in `gateway.yaml` sends the Claude apps gateway's own requests to the identity provider (IdP) through the forward proxy named in `HTTPS_PROXY` or `HTTP_PROXY`, honoring `NO_PROXY`. A value of `false` keeps those IdP requests direct. The field is optional and requires v2.1.227 or later.

```yaml
oidc:
  use_proxy: true
```